**Q: New to the PHP SDK here. I keep seeing compaction mentioned. When did it get a request parameter, and was it stable at that point?**

Version 0.49.0 of the Anthropic PHP SDK (2026-09-15) added the `compaction` parameter together with signed compaction blocks, and it shipped them as beta.

Two more items in that release are useful to know. It added `thinking_mismatch_allowed` entries to `input_transformations`, also as beta; `input_transformations` itself had been added to beta message responses in version 0.43.0 (2026-08-20). It also added `url_sources` to the web fetch tool, a change that carried no beta label. All three additions need 0.49.0 or later.